**Which accounts and tools to have ready**

Authenticating through GitHub calls for a GitHub account, although the MCP Registry also supports other authentication methods. Pushing a package to npm calls for an npm account, which matters only when the Model Context Protocol (MCP) server is package-based. A server written in TypeScript calls for Node.js. Together these three items are the prerequisites of the quickstart for publishing a TypeScript MCP server to the MCP Registry, a service that is in preview.